**Q: I've been at this a while, and local rules sometimes produce odd-looking dates. I gather the legal-clinic `/deadlines` skill will still accept an unusual date if the student confirms it. True?**

A: True. In Anthropic's claude-for-legal legal-clinic plugin, the `deadlines` skill compares the entered due date with the triggering-event date plus the typical range for that deadline type. A date inside the range is written without comment, since the check exists "to catch errors, not to congratulate correct math." A date outside it by a material margin stops the skill before writing. It then asks the student to re-check against the rule cited in the jurisdiction's band file of typical ranges and against the computation-of-time rule. If the student confirms the date is correct (local rule exception, atypical triggering event, tolling, waiver), the entry is added as-is. Otherwise the student recomputes and re-runs `/deadlines --add`.